Anthropic's government request policy has a specific provision for API customers and enterprise customers. If a government seeks data on one of these customers, Anthropic will generally ask the requester to contact that customer in the first instance. The word "generally" matters: redirecting the requester to the customer is Anthropic's usual first step for these two customer types, not a step promised for every request.